A café owner has just approved a square design for her autumn menu. She also wants it on Facebook, in a Story and in her newsletter, and assumes that means three more designs.

The social-content-engine skill in Anthropic's Small Business plugin treats one approved design as feeding several placements. It tells Claude to resize the approved asset rather than generate a new one, and it gives two reasons: resizing costs a fraction of the quota, and it keeps the campaign visually consistent. Her 1080×1080 square post would become a 1200×630 Facebook image, a 1080×1920 Story cover and a 600×400 newsletter block. Each repurposed calendar row is tagged against the asset it comes from, so nobody regenerates a design that already exists.